A changelog entry, under the anthropic-sdk-rust `CLAUDE.md`, has one of these types:

```
feat, fix, perf, revert, chore, docs, style, refactor, build
```

`test` and `ci` are hidden commit types, so CI fails a PR whose entry has one, with or without a `!`. A change that users will notice gets a changelog note, even when it fixes a bug, and so must not have a hidden type. Rejecting input that used to be accepted is one such change, and a different error type is another.